**Worked example: an action that fires twice in a Zoom Meeting SDK macOS app**

Suppose a developer has embedded the Zoom Meeting SDK in a macOS app and notices that an in-meeting action sometimes runs twice, while at other times an expected event seems to go unhandled. Before deep debugging, the developer opens the Meeting SDK macOS preflight runbook from the partner-built Zoom plugin for Claude, found in the anthropics/knowledge-work-plugins repository.

The runbook's fast decision tree has an entry for this symptom. Random event behavior, it says, points to listeners attached multiple times or detached too early. The developer therefore looks at every place where a listener is added and every place where one is removed.

Removal has a defined moment in the runbook's cleanup guidance: listeners and subscriptions are taken off during component or app teardown, and the app also leaves the meeting and releases SDK resources cleanly. The developer checks that no listener is removed ahead of that point.

Next come the handlers themselves. To avoid duplicate actions, the runbook asks that callback, promise and event handlers stay idempotent, which means that running one again does not repeat its effect. The developer also checks the two other event rules, confirming that reconnect and waiting-room transitions have explicit handling and that each meeting or session state change is tied to the identity and role of the participant concerned.